**Q: In the PHP SDK for Bedrock, is the token limit argument `max_tokens` like in the JSON body? And how do I pull out the answer?**

The PHP named argument is camel-cased: `maxTokens`. For Claude in Amazon Bedrock on the `bedrock-mantle` endpoint, create an `Anthropic\Bedrock\MantleClient` with `awsRegion`, then call `$client->messages->create()` with `model`, `maxTokens` and `messages`:

```php
use Anthropic\Bedrock\MantleClient;

$client = new MantleClient(awsRegion: 'us-east-1');

$message = $client->messages->create(
    model: 'anthropic.claude-opus-5-5',
    maxTokens: 1024,
    messages: [
        ['role' => 'user', 'content' => 'Hello, Claude'],
    ],
);

echo array_find($message->content, fn ($block) => $block->type === 'text')->text;
```

The final line searches `$message->content` for the first block whose `type` is `'text'` and prints its `text` property. This example calls Claude Opus 5.5.